An admin at a ferry operator prepares an AWS identity for a timetable chatbot that will send a key in place of signed requests. He copies the permission list from a role that signs its calls to Claude, and wonders whether that list is enough.

It is one entry short if it holds only the inference action. With Claude in Amazon Bedrock (`bedrock-mantle`), a bearer token, which AWS calls an Amazon Bedrock API key, carries the permissions of an IAM identity. That identity needs both of these:

```
bedrock-mantle:CallWithBearerToken
bedrock-mantle:CreateInference
```

The requirement is the same for both token types, but the identity to check differs. For a short-term token it is the IAM identity that generated the token. For a long-term token it is the IAM user the token belongs to.